**Combining two Claude Platform discounts**

You don't have to choose between the 50% discount for asynchronous processing and the savings from reusing prompt tokens, because the two stack. The half-price rate comes from the Batch API, where requests are completed within 24 hours. The reuse savings come from prompt caching, and it remains in effect for requests inside a batch, so one request can benefit from both.